A hotel group's nightly job refreshes the reservation-system key that Claude uses in Slack. For months the job worked with one saved identifier, and this morning it gets `404`, the day after an admin pasted in a new key on claude.ai.

The admin's edit explains it. The key is a credential in a Claude Tag Bundle, which stores secrets for outside services. An update through the Claude Tag API (beta, Claude Enterprise only) leaves the credential's ID as it was. When a person replaces the secret in claude.ai, the credential receives a new ID and the old one returns `404`. Listing the Bundle's credentials with the Python SDK reveals the new ID:

```python
import anthropic

client = anthropic.Anthropic()

credentials = client.beta.organization.claude_tag.bundles.credentials.list(
    "capp_011CZkZjLP1cWxj5EtMmdgbq"
)

for credential in credentials:
    print(credential.id, credential.display_name)
```